**Mid-conversation system prompt edits and status 400**

A mid-conversation system prompt edit, meaning a change to the system prompt after a Claude Opus 5.6 conversation already has turns in it, can fail the Claude API's prefix check. When it fails, the API returns a 400 error. Revised system prompts should therefore be used only for conversations that haven't started yet. For a conversation already under way, leave the system prompt untouched and put the extra instructions in a new message.